After an acquisition, one platform engineer looks after two products: a flight-delay notifier that runs on Claude Platform on AWS, and a hotel-review summarizer on Claude Models on Google Cloud (Anthropic managed). He wants request traces from both in his monitoring tool and isn't sure how to get into the settings on either cloud.

OpenTelemetry export is stable on both, and on the Claude API as well. It works by adding a destination: an observability platform's OTLP endpoint and its authentication.

On AWS, he signs in to the Claude Console through the AWS Console. On Google Cloud, his IAM role sets what he can do. `roles/claude.admin` lets him open the Console and add and change destinations. `roles/claude.user` lets him view them with the API.